# Troubleshooting: a configuration uses key names that you don't recognize

**Product:** Claude Desktop on 3P (third-party), managed configuration.

**Symptom:** An inherited MDM profile or local configuration file contains `coworkEgressAllowedHosts` or `coworkVmDiskSizeGB`, and a colleague's newer configuration has neither.

**Cause:** Both are the names that two Capabilities keys had before version 19.28495.0.

| Name before 19.28495.0 | Current name | Name in the app |
| - | - | - |
| `coworkEgressAllowedHosts` | `allowedEgressHosts` | Allowed egress hosts |
| `coworkVmDiskSizeGB` | `workspaceVmDiskSizeGB` | Workspace VM disk size |

Each of the two keys also works with Admin Console deployments.

**Check next:** Make sure that you aren't confusing the egress key with a neighbor. `allowedEgressHosts` belongs to a group of network and file access keys that includes `allowedWorkspaceFolders` (Allowed workspace folders), `blockReadsOutsideWorkingDirectories` (Block reads outside working directories) and `skipWebFetchPreflight` (Skip WebFetch domain check). The whole group is in Capabilities and works with the Admin Console.

A different host list, `sshHostAllowlist` (SSH host allowlist), is one of the SSH keys. Its companions are `sshConfigs` (SSH connections), `sshClientPath` (SSH client program), `sshTransport` (SSH connection engine), `sshHostSandboxUnavailable` (When the sandbox cannot start on an SSH host) and `remoteFileDownloads` (SSH and WSL file downloads). These six Capabilities keys work with the Admin Console too. The exception among the SSH keys is `sshHostProgramsPreinstalled` (Use preinstalled programs on SSH hosts), which has no Admin Console badge, the marker for keys that also work with that kind of deployment.